**Q: So we rolled out Claude Enterprise a while ago, and my director wants numbers on how much the company is actually picking it up. I'd love to fetch those with a script. What should I be looking at?**

Look at the Analytics API, which is included in the Claude Enterprise plan. It gives programmatic access to aggregated engagement and adoption metrics for your organization, which matches the company-wide picture your director is asking for. The key word is aggregated: the metrics are combined figures for the organization. Enterprise also includes a separate Compliance API, which is the one that provides activity logs, chat histories, and file content with filtering by user and time range. For adoption reporting, the Analytics API is the right choice.